**We switched off "Check prompts and tool calls" in Inference hooks. I assumed the prompt timeout would be meaningless now, so why can I still edit it?**

It still has work to do. In Inference hooks for Claude Enterprise, **Prompt verdict timeout (ms)** limits how long Anthropic waits for your AI security server's allow or deny verdict on a prompt. Two other things rely on that same value: **Test connection**, which sends a synthetic test prompt, and the recovery checks sent after the circuit breaker trips. That is why the field stays editable while **Check prompts and tool calls** is off.

It doesn't govern files. File checks, which are in beta, use a separate setting, **File verdict timeout (ms)**.